**`behavesAs` on a `modelPicker` row**

`behavesAs` is an optional string on a row of Claude Code's `modelPicker` setting, which defines entries for the `/model` picker. It requires v2.1.257 or later and is meant for a row whose `model` is newer than your Claude Code version. Set it to the ID of a model that version already knows, such as `claude-opus-4-8`. Claude Code then applies the known model's capabilities and effort defaults to the row rather than treating its model as unknown. The label and the model ID sent in requests are unchanged. The field sits beside `model`:

```json
"behavesAs": "claude-opus-4-8"
```